Claude Models on Google Cloud (Anthropic managed) is a platform where you write the self-hosted sandbox worker for Claude Managed Agents (beta) yourself. That worker authenticates with Google Cloud credentials, not the environment key. For custom tools, which are tools your own code runs, have the worker send the result of each one as a `user.custom_tool_result` event.